An engineer who has signed the paperwork for Anthropic's playground repository wants to paste a snippet into an issue thread purely to illustrate a point, without licensing it to anyone.

The claude-code-playground Individual Contributor License Agreement (CLA) v2.2 defines "submitted" broadly: any form of electronic, verbal or written communication sent to Anthropic, PBC or its representatives. That includes electronic mailing lists, source code control systems and issue tracking systems managed by, or on behalf of, the company for discussing and improving the Work, meaning the products Anthropic, PBC owns or manages. An issue comment can therefore count as submitted. The agreement provides an exclusion: communication that the contributor conspicuously marks, or otherwise designates in writing, as "Not a Contribution" is left out. The engineer can put those exact words prominently above the snippet.